**Q: I've been on Netlify for years and don't need an overview. I assume the Netlify Skills plugin stays at the conceptual level and skips implementation details?**

That assumption is mistaken. The marketplace listing for Netlify Skills, a plugin for Claude Code, says its skills cover practical details. The ones it names include:

- Drizzle ORM setup for Netlify DB, Netlify's managed Postgres
- edge function middleware with the Deno runtime
- CDN cache control
- image transformation URLs
- `netlify.toml` configuration
- deployment workflows

The modern function syntax, `export default async (req, context)`, is on the same list. These details sit inside the plugin's 12 skill references, each of which is loaded on demand when it is relevant to your task.